Voice mode (beta) is turned on in Claude on the web or in Claude Desktop with a few steps. Log in to the Claude account, start a new chat, and select the sound wave symbol in the lower right corner of the chat window. Then start talking, and the spoken prompt automatically populates in the chat input. Once the user finishes saying the prompt, Claude responds and the conversation continues.